cTAKES, MedSpaCy, Amazon Comprehend Medical and Google Healthcare NLP are said to share an output shape for clinical assertions, in which a finding's presence, its temporality and its experiencer are recorded on separate axes rather than as one label. That claim is made in `references/assertion-classes.md`, the reference for Anthropic's clinical-note-extract skill in the anthropics/healthcare GitHub repository, which uses the same three-axis model.